Deal teams at private-markets firms work daily with confidential information memorandums (CIMs), data rooms, filings, models, memos and limited partner (LP) letters. To show investment professionals how Claude deals with this document-heavy work in everyday deal workflows, Anthropic offers a session that can be watched on demand. Its speakers are Peter Nolan and Jonathan Kim of Anthropic and Victoria Yeow of Apollo, and its title is "Claude for Investing Teams."